**Clio**

Clio analyzes usage patterns while protecting user data. The Anthropic Privacy Center explains how it does this in an article titled "How does Clio analyze usage patterns while protecting user data?" Readers can find that article at privacy.claude.com in the Commercial Customers collection, the set of privacy articles for the API, the Console, and the Team and Enterprise plans.